**Who can turn off a recurring post from Claude in Slack?**

Suppose a teammate asked Claude to post a Friday rollup in your Slack channel, and the team now wants it moved or stopped. You don't need to track that teammate down. Everyone in the channel is able to see which jobs exist, shift their times, pause them, stop them or swap in replacements. These recurring jobs are called routines, or standing work, and in Claude Tag they can be managed by any member of the channel they belong to.